**What's a tidy way to route incoming Zoom WebSocket messages to different functions in JavaScript?**

Use a lookup object. The WebSockets event reference in the Zoom plugin, a partner-built Claude plugin in Anthropic's knowledge-work-plugins repository, defines an `eventHandlers` object whose keys are event names, such as `'meeting.started'` or `'recording.completed'`, and whose values are functions. The message listener on the WebSocket `ws` parses the data, finds the function by name, and passes it the payload. When no handler matches, it logs the event name.

```javascript
const eventHandlers = {
  'recording.completed': (payload) => {
    downloadRecordings(payload.object.recording_files);
  }
};

ws.on('message', (data) => {
  const event = JSON.parse(data);
  const handler = eventHandlers[event.event];

  if (handler) {
    handler(event.payload);
  } else {
    console.log(`Unhandled event: ${event.event}`);
  }
});
```

Handlers receive `event.payload` rather than the whole message.